The `anthropic-version` header is an optional string header of List Academy Enrollments (`GET /v1/organizations/academy/enrollments`), the beta Claude API endpoint that lists members' Claude Academy enrollments. The example curl request sets it to `2026-10-21`:

```bash
curl https://api.anthropic.com/v1/organizations/academy/enrollments \
    -H 'anthropic-version: 2026-10-21' \
    -H "Authorization: Bearer $ANTHROPIC_API_KEY"
```

The other header supplies an Admin API key with the `read:academy` scope. The endpoint works for Claude Enterprise organizations only, not for Claude Platform (Claude Console) organizations or organizations with HIPAA readiness enabled.